Setting permissions tool by tool in Claude Managed Agents is done with permission policies. A developer picks among three policy types. The one that can end in any of three outcomes is `auto`, and the other two are `always_ask` and `always_allow`. When reading events, the fields connected with this feature are `evaluation` and `evaluated_permission`, so code that inspects events for permission information looks for those two names.